**Roles in Claude Team and Enterprise organizations**

Every person in a Claude Team or Enterprise plan account holds a role, and that role decides what the person can see and do. Four roles are built in: User, Admin, Owner and Primary Owner.

The four roles share a common base. A User, an Admin, an Owner and the Primary Owner can each create and modify chats and work in projects. All four can also use the new version of projects, a beta feature, once the organization has turned it on. The roles diverge on administrative work such as billing, membership and security settings.

The Primary Owner is a singular position. An organization on either plan has exactly one at most, and that seat consumes one of the plan's licenses. The account does not need to belong to a named employee, because a service account that is tied to no individual user can serve as Primary Owner. Two permissions belong to this role alone: requesting data exports and requesting Primary Ownership transfers. An Owner has neither, and the same is true of Admins and Users.

Enterprise plans add a mechanism that Team plans lack, called custom roles. Custom roles control feature access at the group level. When a member's role is set to "Custom", that member starts with no default permissions. Everything the member can access comes from the custom roles assigned to the groups they belong to. The shared base described above is a property of the four built-in roles, so it should not be assumed for a member set to "Custom".